**An API to pause against, with no sandboxes yet**

Re-pausing agents after a self-hosted Claude Managed Agents restore needs running servers while sandboxes stay down. So the backup restore stops short of "Start the old server", and only the server components launch. On Kubernetes, upgrading the sandbox chart would launch sandboxes, so only the server chart gets `helm upgrade`; autoscaled servers need their own two-step start, and a failed upgrade with ready servers must be resolved first. On Docker Compose, skip the whole stack and start the `cma-server` service, along with `lb` when `docker-compose.scale.yml` is in use.